For Claude Fable 5 and Claude Mythos 5, the system card is the reference on two subjects: the safety evaluations of these models and the deployment decisions made for them. A reviewer interested in either model, or in both, opens the same document at https://www.anthropic.com/claude-fable-5-mythos-5-system-card. It should not be confused with the system prompt, a different item that refers to the prompt Claude Fable 5 uses on claude.ai and in the Claude apps.